Samir, a consultant advising a publisher on AI tools, wants evidence from a company that works with many models, in addition to Anthropic's own benchmarks.

Quora offers one such report. Its product Poe is one of the largest multi-model AI platforms, giving millions of users access to over 200 models through a single interface. Internal teams at Quora tested Claude Opus 4.6 with dynamic filtering, the web search feature released February 17, 2026 in which Claude writes and runs code to filter results before they reach the context window. Gareth Jones, Product and Research Lead at Quora, said it "achieved the highest accuracy on our internal evals when tested against other frontier models." Samir can cite the statement as Quora's claim about its own internal evaluations, which Anthropic published as a customer spotlight with the release.